A developer habitually stages everything in her git working folder at the end of the day. She is assessing a legacy system with API keys in its source and wants to know what stops the list of found keys from landing in a commit.

When credentials are found, the `modernize-assess` command of the code-modernization plugin tells Claude to handle the ignore rules first. It must ensure `analysis/.gitignore` contains these two entries, creating the file or appending to it:

```
SECRETS.local.md
*.local.patch
```

`SECRETS.local.md` is the credential inventory. In a git repo, Claude is also to verify the rule before writing any finding:

```
git check-ignore -q analysis/$system/SECRETS.local.md
```

Here `$system` is the name of the system under assessment. The order matters: the check comes before any finding is written, because the assessment gets shared and committed.